# Checklist for the old device before a Claude Desktop on 3P export

An export from Claude Desktop on third-party (3P) saves your data to a zip file for import on a new device. Work through this list while the old device is still in front of you.

- [ ] **Update Claude Desktop.** In versions before 6.6395.0, a project's files, a session's attached files, or a session's output files are dropped from the export whenever that group adds up to more than 100 MB.
- [ ] **Save the text of your Instructions for Claude.** The export doesn't include it, so you copy it over yourself. Find it in **Settings > Your Claude**. Before Claude Desktop 19.9903.0, look in two places: **Instructions for Claude** in **Settings > Appearance** and **Global instructions** in **Settings > Cowork**.
- [ ] **Copy the folders of design systems you added on this computer.** You add them again on the new device. Any changes Claude made to a design system after you added it are not stored in those folders.
- [ ] **List what you must set up again.** Sign-ins, saved API keys, and connectors stay behind. So do tool permissions such as **Always allow** and **Blocked**, desktop extensions, marketplaces, plugin settings, plugins other than the ones you uploaded, and environment variables for Code sessions.
- [ ] **Note your app preferences.** Language, theme, and notification preferences aren't exported.
- [ ] **Account for Claude Code in the terminal.** The export covers neither the Claude Code sessions you started in a terminal nor Claude Code's own settings and plugins.

Keep the old device until the move is finished, since your data remains on it.